**My batch builder personalizes the system prompt a little for every Claude request, and only some requests tag the contract template for caching. Does that hurt my hit rate?**

Both habits work against the recommended setup for prompt caching in Claude's Message Batches API. Cache hits are more likely when every Message request in the batch includes identical `cache_control` blocks and the requests share as much cached content as possible.

Give all requests the same system messages and the same long document, tagged the same way:

```json
{"type": "text", "text": "<contract template>", "cache_control": {"type": "ephemeral"}}
```

Let the user message carry what differs per request. Hits are still best-effort, because batch requests run asynchronously and concurrently.